**Q: If Claude's script needs data for eight employees, do I get eight separate API responses, one per tool call?**

Not necessarily. With programmatic tool calling (PTC) on the Claude API, Claude writes code that runs in the code execution environment and calls your tools from that code. One response can hold many of those calls at once.

The Claude Cookbook tutorial on PTC, published November 24, 2025, showed this with `claude-sonnet-4-6` and a mock expense API. The second API response of its example run contained eight `tool_use` blocks, all for the `get_expenses` tool, covering engineering employees ENG001 through ENG008. Write your handler to loop over every block in `response.content`, because reading only the first tool call would miss the other seven.